**Load testing tools, resources and prompts together**

Hitting a single tool with unchanging arguments is a poor model of what an MCP server really receives. To blend tool calls, resource reads and prompt fetches in one MCP Inspector load test, describe them as weighted steps in a file and pass it with `--load-scenario`. Keep `--method tools/call`, even for a mix containing `resources/read` or `prompts/get`, as it is what selects the load mode. Drop `--tool-name`, `--tool-arg`, `--tool-args-json` and `--tool-metadata`, which are refused alongside a scenario.

```bash
mcp-inspector --cli <server> --method tools/call \
  --load --load-scenario scenario.json --load-duration 30 --load-concurrency 20
```